**Troubleshooting: 400 "The block is bound to a different conversation"**

*Symptom.* A Claude Messages API request to a model with preserved thinking, such as Claude Fable 5.2, is sent with the beta header `thinking-binding-controls-2026-08-01` and `thinking.block_binding.prefix_mismatch_behavior` set to `"error"`. It fails with:

```text
messages.7.content.0: Invalid `signature` in `thinking` block. The block is bound to a different conversation. Remove the block, or set `thinking.block_binding.prefix_mismatch_behavior` to "drop_block". Content that preceded this block when it was created is missing from this request, starting at `messages.2`.
```

*Cause.* The signature of a `thinking` block records the conversation that came before it, and the request no longer matches that record. The leading path identifies the failing block. The last sentence points to the first changed location, here `messages.2`. Its wording depends on the kind of edit, and some errors omit it.

*What does not help.* Retrying. The API rejects the request before producing output, and an identical body gets the same 400.

*How to investigate.*

1. Compare this request with the previous one in the conversation. A diff of consecutive requests needs only your own sent data, which makes it the dependable detector.
2. Check the 400 response for an `anthropic-thinking-prefix-mismatch` header. If it is there, `pattern` hints at the type of edit and `changed_validated` names the first changed path. Anthropic has not published it, so treat it as optional help.
3. Expect less detail for foreign blocks. The header gives kind, pattern and changed path only for blocks your own organization created; for others it reports just the bare fact.

*Ways forward.* The message offers two: remove the block, or switch to `"drop_block"`. A block that the check drops is not billed.